**Scenario: the first night of a review-tagging job**

Priya schedules an overnight job that tags restaurant reviews through the Claude API. It uses JSON outputs, the structured outputs mode in which Claude's response follows a supplied JSON schema.

She picks `claude-haiku-5-5`. The other Haiku model with structured outputs support is `claude-haiku-4-5-20251001`. Her manager asks about the Fable and Mythos lines, and she confirms that they qualify as well: `claude-fable-5`, `claude-fable-5-1` and `claude-fable-5-2` on one side, and `claude-mythos-preview`, `claude-mythos-5`, `claude-mythos-5-1` and `claude-mythos-5-2` on the other.

The manager also wonders whether the feature ties the team to one vendor. Priya answers that it holds stable status on the Claude API, on three AWS routes (Claude Platform on AWS, Amazon Bedrock and Amazon Bedrock (bedrock-runtime)), on Microsoft Foundry, and on Claude Models on Google Cloud, whether Anthropic managed or Google managed.

At 1 a.m. a request fails with status 529. Priya's morning log review finds no generated text for it, which fits a known cause: the API can return 429 or 529 while it is compiling a JSON output schema, before Claude starts. Her worker had put the request back in its queue, and retrying later is the right response.

A second finding needs a real fix. The required `dish_mentioned` string does not allow `null`, and Claude might invent a value for reviews that name no dish. She keeps the property required and adds `null` as a permitted value.